**`unavailable` means the advisor model isn't available, right?**

*That was my reading, so I told on-call to check the model ID whenever it appears.*

The code for that situation is `model_not_found`. In Claude's advisor tool (beta, Messages API), `error_code: "model_not_found"` says that the advisor model configured in the tool definition's `model` field is not available, so that is the one to send people to the model setting for. `error_code: "unavailable"` is the catch-all for any advisor failure that doesn't fit a more specific code such as `overloaded` or `prompt_too_long`. You'll find either one in an `advisor_tool_result` block with content type `advisor_tool_result_error`, while the request succeeds and the executor model proceeds without further advice.